A grading helper for a coding bootcamp has to record each score through a tool, so its developer compels a call to that tool in every Messages API request. She also wants Claude Haiku 5.5 to reason about the student's submission before scoring, yet the responses contain no thinking blocks.

The two wishes conflict as configured. On Claude Haiku 5.5, a forced tool call skips thinking. Forcing means setting `tool_choice` to `any` or to a named tool, and in both cases the response starts with the tool call.

To let the model think first, she stops forcing the call:

```json
"tool_choice": { "type": "auto" }
```

She then states in the prompt when the tool should be used, for instance: "After you have evaluated the submission, call the scoring tool to record the grade."